**Continuing a conversation without `fallbacks`**

An application might stop setting `fallbacks` partway through a Claude API conversation while its history still holds a `fallback` block, the marker left when server-side fallback switched models after a refusal. Removing the `fallbacks` field doesn't remove the beta requirement. For the API to accept that block, the request must still enable a `server-side-fallback` beta, and `server-side-fallback-2026-07-01` is one such beta header value.